**Q: I turned on Enable for your team for Claude in Chrome. Laptops on the latest Claude Desktop connect fine, but a few older ones won't. We're on third-party (3P) and recently switched off local MCP servers. Related?**

A: That's a likely cause. Versions of Claude Desktop on 3P before 20.24353.0 don't connect to Claude in Chrome, Anthropic's browser extension, while the **Allow local MCP servers** switch is off. You'll find that switch on the **Connectors** page under **Desktop 3P**. As long as any device runs a version before 20.24353.0, keep it on. In Claude Desktop 20.24353.0 or later the switch has no effect on Claude in Chrome, which fits your updated laptops connecting normally.